# How to Build Your AI Fluency When Working with Claude

AI fluency, the skill of collaborating with AI safely and effectively, is a matter of degree, and most people can take it much further. Anthropic's AI Fluency Index report (February 2026), based on Claude.ai conversations, named three areas where many users could improve. The steps below put them in the order you would use them.

**Step 1: Set the terms of the collaboration.** Tell Claude how you want it to interact with you. Users did this in only 30% of the conversations studied, yet establishing expectations up front can change the dynamic of everything that follows. The report suggests instructions like these:

```text
Push back if my assumptions are wrong.
Walk me through your reasoning before giving me the answer.
Tell me what you're uncertain about.
```

**Step 2: Stay in the conversation.** Treat the first response as a starting point only. Ask follow-up questions, push back on any part that doesn't feel right, and refine what you're looking for. Iteration and refinement, which means building on earlier exchanges instead of accepting the first answer and moving on, was the single strongest correlate of all other fluency behaviors in the data.

**Step 3: Question polished outputs.** When the result looks good, pause and ask three things:

- Is this accurate?
- Is anything missing?
- Does this reasoning hold up?

This step is easy to skip. In the report's data, polished outputs coincided with lower rates of critical evaluation, even though the same users went to greater lengths to direct Claude's work at the outset.